**Putting an emoji into a Claude Code prompt**

To add ❤️ or another emoji to a prompt in Claude Code, start at the beginning of the input or after a space and type a colon with two or more characters of the emoji's name, like `:hea`. Suggestions pop up, and pressing `Tab` or `Enter` inserts the highlighted one. If you know the full name, type `:heart:` and the swap happens on the final colon. Colons in the middle of a word or URL bring up no popup. These colon-and-name sequences are called emoji shortcodes.